**Train/test split checklist**

A train/test split for hill-climbing a Claude-powered app separates cases the analyzer reads (train) from cases it never opens (test). A sound one meets these conditions:

1. It is drawn at random and stratified by `tags[0]`, never by baseline score.
2. Train is big enough to contain a handful to a couple dozen failures, on which the analyzer may focus.
3. After the baseline run, train and test means agree within noise; otherwise the split is re-drawn before round 1.